**Q:** Building an intake form for Agent Skills at our company. Submission includes `convert.py` and `setup.sh`. What rating?

**A:** High. In the enterprise risk tier assessment for Agent Skills, any script in the Skill directory falls under the code execution indicator. The file patterns to look for are `*.py`, `*.sh`, and `*.js`, so both of your files match. Code execution is a High concern because scripts run with full environment access. On your form, flag the submission for that indicator and evaluate it before you approve deployment, including running the scripts in a sandboxed environment to see whether their outputs fit the Skill's description.